# Worked example: rolling out Cowork by team with group mappings in Claude Enterprise

A Claude Enterprise organization wants Marketing to have Cowork under a custom role. It already uses group mappings, the setting that assigns roles from identity provider (IdP) groups, so the group mappings migration path is open to it. Its custom roles and groups are built, member assignments are verified, and Cowork is still off for the organization.

**Pilot.** Anthropic recommends staged migration on either path, beginning with one team or department, so the Owner starts with Marketing. In Organization settings > Organization and access, she finds the role mappings section, assigns the Marketing IdP group to the "Custom" role, and saves. Marketing's members become "Custom" on the next sync.

**Who follows which rules.** At this point three members are in different positions:

- Ana is only in Marketing, which is mapped to "Custom." She follows the custom roles assigned to her groups in Claude.
- Ben is only in Sales, still mapped to User. Organization-level capability settings govern him.
- Chen is in both IdP groups. "Custom" takes precedence, so custom roles govern Chen too.

**Verify and expand.** The Owner checks that Marketing's feature access matches its group and role assignments. Had something been wrong, she would have switched the affected members back to their previous role while adjusting. The setup holds, so she maps further IdP groups to "Custom."

**Enable the feature last.** With roles, groups, and migration complete, she opens Organization settings > Cowork and enables Cowork at the organization level. Waiting until now means custom role capabilities were in place first, leaving no window for unauthorized members to use Cowork.